A warehouse coordinator named Devon starts most mornings with a pile of mixed requests: a sales rep wants a price to send a pallet sample, a customer wants to know where a box is, and a manager wants a valuable order covered in case it breaks. Each request used to mean a different screen.

With the EasyPost plugin for Claude, Devon can put these to Claude directly once his EasyPost account is connected. The plugin lets a user ask Claude to get shipping rates, buy labels, check delivery status, confirm live carriers, add insurance coverage, or check a claim. So the rate question, the whereabouts question, and the coverage request can each be asked in plain words, and a follow-up about an open claim fits the same pattern.